# Worked example: porting a raw Bedrock request for Claude to TypeScript and Python

A developer has tested Claude Opus 5.6 on Amazon Bedrock's `bedrock-runtime` endpoint with cURL, using the US regional (CRIS) endpoint, which the `us.` model prefix selects:

```bash
curl https://bedrock-runtime.us-west-2.amazonaws.com/model/us.anthropic.claude-opus-5-6/invoke \
  --aws-sigv4 "aws:amz:us-west-2:bedrock" \
  -u "$AWS_ACCESS_KEY_ID:$AWS_SECRET_ACCESS_KEY" \
  -H "x-amz-security-token: $AWS_SESSION_TOKEN" \
  -H "content-type: application/json" \
  -d '{
    "anthropic_version": "bedrock-2023-05-31",
    "max_tokens": 1024,
    "messages": [{"role": "user", "content": "Hello, world"}]
  }'
```

Reading the request piece by piece: the hostname and the `--aws-sigv4` string both name `us-west-2`, the key pair travels through `-u`, and the session token has its own header. The model ID sits between `/model/` and `/invoke`. The JSON holds three fields: `anthropic_version`, `max_tokens` and `messages`.

The developer's applications run Claude Opus 4.6, so the SDK versions use its regional ID. In an SDK, the model becomes a `model` parameter and the region becomes a constructor option. TypeScript imports `AnthropicBedrock` as the default export of `@anthropic-ai/bedrock-sdk` and spells the option `awsRegion`:

```typescript
import AnthropicBedrock from "@anthropic-ai/bedrock-sdk";

const client = new AnthropicBedrock({ awsRegion: "us-west-2" });

const message = await client.messages.create({
  model: "us.anthropic.claude-opus-4-6-v1",
  max_tokens: 256,
  messages: [{ role: "user", content: "Hello, world" }]
});
```

Python imports the class from `anthropic` and spells the option `aws_region`:

```python
from anthropic import AnthropicBedrock

client = AnthropicBedrock(aws_region="us-west-2")
message = client.messages.create(
    model="us.anthropic.claude-opus-4-6-v1",
    max_tokens=256,
    messages=[{"role": "user", "content": "Hello, world"}],
)
```

For models numbered 4.6 or lower, install the last major versions before API version `2026-10-21`: `npm install @anthropic-ai/bedrock-sdk@0` and `pip install -U "anthropic[bedrock]<2"`.